# Code review: onboarding notes for the Claude Agent SDK Excel Demo

A teammate submitted these notes for trying out Anthropic's Excel Demo, an Electron desktop app in which Claude creates, analyzes and manipulates spreadsheets:

```bash
git clone https://github.com/anthropics/sdk-demos.git
cd sdk-demos
npm start
# UI code: src/main/
# Next step: roll out to all customers
# Demo bugs: send to Anthropic Support
```

**Line 2.** The demo is in a subfolder, so change to `sdk-demos/excel-demo`, where its `package.json` is.

**Line 3.** Dependencies have to be installed before launch, and the API key step is missing. The corrected sequence:

```bash
git clone https://github.com/anthropics/sdk-demos.git
cd sdk-demos/excel-demo
npm install   # or bun install
# configure the Anthropic API key
npm start     # or bun start
```

**Line 4.** The folder is mislabeled. `src/main/` is the Electron main process, and the React UI components are in `src/renderer/`. Please also mention `agent/`, which holds the Python examples and the Excel agent setup.

**Line 5.** Remove this. The Excel Demo is intended for local development only, and it should not be deployed to production or used at scale. It is sample code under the MIT license, provided as-is for demonstration purposes.

**Line 6.** Anthropic Support at support.anthropic.com is the destination for API questions. Issues with the demo belong in GitHub Issues at github.com/anthropics/sdk-demos/issues, and for issues with the Claude Agent SDK itself, the place to turn is the SDK documentation.